**Q: I'm new to trade studies. What goes into the memo that Claude writes with the trade-study-report skill?**

A trade study is the formal way an engineering team chooses between design options, and the decision memo is the document that defends the pick in review. In Step 6, the trade-study-report skill of the Claude for Manufacturing plugin writes a memo with five parts. It gives the recommendation, the reasoning behind it, and the sensitivity finding, which comes from varying the criterion weights and seeing how the result responds. It also states which options were ruled out and why, and it lists the residual risks in the recommended option.